Marcus, a network administrator, runs three remote MCP servers on one hostname: two under different paths and one on its own port. He already manages DNS text entries for email, and he plans to announce the servers the same way.

The authors of MCP Server Cards examined that idea. SEP-2127 (created 2026-01-21, now Final) considered DNS TXT records for discovery, similar to DKIM or SPF, and found them too restrictive. They are limited to domain-level discovery and would not work for path-based or port-based Model Context Protocol servers, which is exactly what Marcus has.

He can instead publish a card, a public metadata document served over HTTP, for each server at the recommended location `<streamable-http-url>/server-card`. An AI Catalog, which links to or embeds multiple cards, can go at `/.well-known/ai-catalog.json` for domain-level discovery.